The account email check is a prompt that Claude Code gained in version 2.1.317, released on November 3, 2026. It covers web tool calls and shell tool calls. When one of those calls is about to send the user's account email address to the network, the check asks the user before the address is sent.